Beta headers in the Claude API give access to experimental features and new model capabilities before they become part of the standard API. One example is `task-budgets-2026-03-13`, which is required for task budgets, a beta Messages API feature on select models that tells Claude how many tokens it has for a full agentic loop. Sending the header lets a request use the feature while it is still in beta.